`match.claims`, an optional Map of String on the Anthropic Terraform provider's `anthropic_federation_rule` resource, lists `{claim: value}` pairs that are matched exactly against the top-level claims of the verified JWT. It works only for claims whose values are strings. A non-string claim has to be tested with `match.condition`, which takes a CEL expression.

```terraform
match = {
  claims = {
    event_name          = "push"
    ref                 = "refs/heads/main"
    repository_id       = "123456789"
    repository_owner_id = "987654321"
  }
}
```